A token printed from a user's gcloud sign-in holds all of that user's Google Cloud permissions, so this helper script shouldn't be used where people run Claude Desktop Code sessions over SSH:

```bash
#!/bin/bash
exec gcloud auth application-default print-access-token
```

With Claude Models on Google Cloud (Anthropic managed), base the script's token, and any credentials file on the host, on something like a dedicated service account that has just one role, `roles/claude.user`. That role still lets the identity read and modify resources across all of the project's workspaces, and sessions running locally on the device take on the script's identity too.